A developer of a museum audio-guide product builds a test form with one box per setting for a trial run of the guide assistant. He needs to decide what a blank box, an "off" switch and a filled box should each send.

The form maps onto `agent_with_overrides` in Claude Managed Agents, which replaces parts of an agent's stored configuration for one session. Every overridable field has three states:

- **Omitted:** the session inherits the value from the referenced agent version.
- **`null`, or `[]` for list fields:** the session runs with the field cleared.
- **A value:** it replaces the agent's value in full.

Clearing applies in full to `system` and `skills`. The other three fields have exceptions that return a 400: `model` is never clearable, `tools` can't be cleared while effective `skills` is non-empty, and `mcp_servers` can't be cleared while effective `tools` holds an `mcp_toolset` referencing one of the agent's servers.